`kms:ViaService` is the condition that confines the KMS permissions of the `ingest`, `read` and `maintenance` roles in the Enterprise Frontier Safeguards (EFS) Terraform file for a customer-held Amazon S3 bucket. With it, those permissions work only through S3, and the resource is only the key that the file creates. The `read` role's statement shows the pattern:

```hcl
{
  Sid       = "DecryptThroughS3"
  Effect    = "Allow"
  Action    = ["kms:Decrypt"]
  Resource  = aws_kms_key.retention.arn
  Condition = { StringEquals = { "kms:ViaService" = local.s3_via_service } }
},
```

For `ingest` and `maintenance`, the action list also contains `kms:GenerateDataKey`.